A user asks a question in the middle of a long tool call and hears nothing back until the tool finishes. That silence is the default behavior of Claude Managed Agents, where an ordinary tool call holds up the agent until the result arrives, so neither replies nor other work can happen. The feature that lifts this restriction is async tools, available in beta on select models, and it lets the conversation and the agent's work continue during the call.